**Adding and removing people in a Zoom Team Chat mention group**

Adding channel members to a mention group in the Zoom Team Chat API is a POST, operation ID `addAChannelMembersToMentionGroup`. Taking them out again is a DELETE, `removeChannelMentionGroupMembers`, and checking who is in the group is a GET, `listTheMembersOfMentionGroup`. The partner-built Zoom plugin's Team Chat reference in anthropics/knowledge-work-plugins places all three operations on one path, which carries both the channel ID and the mention group ID:

```
/chat/channels/{channelId}/mention_group/{mentionGroupId}/members
```